**Q: I assumed a Claude Tag domain update works like an append. If I send one new path pattern, it gets added to the existing ones, and anything I omit is reset to defaults, right?**

Both assumptions are backwards. When you update a Bundle's domain entry through the Claude Tag API (beta, Claude Enterprise organizations only), whatever you omit stays as it was. That holds for nested fields too: leaving `methods` out of the `match` object, which selects the requests the entry covers, keeps the stored methods.

A list that you do send overwrites the stored one completely. If the entry has three items in `path_patterns` and your update sends a list with one pattern, the entry ends up with just that pattern. To add a fourth, send all four.